**Anthropic Economic Index**

The Anthropic Economic Index is a public dataset that tracks how Claude is used. It follows usage along three lines: across countries, across occupations, and across tasks. Its measurements are taken from Claude conversations. A plugin of the same name, listed in the Claude marketplace on claude.com, lets Claude query the dataset.